Five types appear in Rust code that opens a Claude Managed Agents (beta) session with a spending cap and async tools, and they arrive through two imports. The two that describe an amount of money come from `anthropic::types::beta`. The three that describe the request, its budget and its async tools setting come from `anthropic::types::beta::sessions`.

```rust
use anthropic::types::beta::{BetaCurrency, BetaMonetaryAmount};
use anthropic::types::beta::sessions::{
    BetaManagedAgentsBudget, BetaManagedAgentsSessionAsyncToolsParams, SessionCreateParams,
};
```